**Q: I've handled Text Completions streaming for a long time and I'm moving to Claude's Messages API. Why does the streaming format feel more involved?**

A Messages API stream can carry more than one piece of content. A reference answer in Anthropic's Claude Cookbook guide on retrieval augmented generation (RAG), published July 2, 2024, explains that streaming responses from the Messages API can contain multiple content blocks, and that those blocks can be of varying types. That is what makes them more complex than Text Completions streaming responses. When you port your stream handler, drop any assumption that a response holds one block of one type. Another reference answer in the same guide names two delta types that a Messages stream can include: `text_delta` and `input_json_delta`.